**Q: I'm new to this. Is Claude's web search tool covered by what I already pay for tokens, or is it a separate charge?**

It is a separate charge that comes on top of tokens. On the Claude API, web search costs $10 USD per 1,000 searches. You also pay standard token costs for the content that the searches generate.

The search fee works out to one cent per search. An application that triggers 5,000 successful searches on the Claude API pays $50 USD in search fees, plus whatever its token usage costs. Budget for both parts, because the $10 USD per 1,000 rate pays only for the searches themselves and does not include any tokens.